**Q: The finished protocol from the clinical-trial-protocol-skill is `02_protocol_draft.md`, right?**

No, that file is the draft available after Step 4. The final deliverable of the full workflow in the clinical-trial-protocol-skill, from the anthropics/life-sciences repository, is this markdown file:

```
waypoints/protocol_complete.md
```

It results from Step 5, which concatenates all of the protocol's section files into one complete document. You trigger that step by picking "Concatenate Final Protocol (Step 5)" in the Protocol Completion Menu, the menu shown after Step 4. The Final Summary displayed afterward gives the location of `waypoints/protocol_complete.md` as the final deliverable.